**Q: Besides the score itself, what should be written down with a baseline so that later eval rounds on a Claude app stay comparable?**

Record an environment fingerprint with it. When hill-climbing a Claude-powered app (iterating on it against a fixed eval), the fingerprint covers:

- the repo commit
- the lockfile hash
- local patches or stubs
- disabled tools
- the model id

Writing it once isn't enough: re-verify it before each round's run. If it has changed, for example because the lockfile hash differs or a tool that was disabled is now enabled, take a new baseline. Don't reason about whether the change helped or hurt the score, because the comparison with the old baseline is broken either way.